Blind testing was used to judge whether an AI agent's cloning experiment designs held up against human work. The verdict, as Anthropic's customer case study gives it, was equivalence with what an expert with 5+ years of experience produces. The designs came from Biomni, an agent created by Stanford researchers that uses Claude to automate biomedical tasks, including experimental protocol design.